# Pilot plan: estimating Claude Code spend before a wider rollout

**Goal.** Produce a cost baseline for our own developers. The recommended approach for Claude Code is a small pilot group first, measured with the built-in tracking tools, and a wider rollout afterwards.

**Step 1: align the estimate with our rates.** If the organization has contracted rates, an administrator adds a `modelPricing` table to the Claude Code managed settings. The cost figure in `/usage` then uses those rates in place of list price. Pilot members can confirm that the table is active, because their `Estimated cost` line will include the note `at your organization's configured rates`.

**Step 2: record sessions.** Each pilot member runs `/usage` at the Claude Code prompt and copies what appears under the **Session** heading:

- `Estimated cost` for the session
- total duration (API) and total duration (wall)
- total code changes, as lines added and lines removed
- usage by model: input, output, cache read and cache write tokens, with a dollar figure for each model

The dollar amounts are estimates and not authoritative billing. For anyone on Pro, Max or Ultra, `Estimated cost` is not the bill.

**Step 3: compare with published averages.** Across enterprise deployments, the average Claude Code cost is around $13 per developer per active day, and $150-250 per developer per month. For 90% of users, an active day costs less than $30. These figures serve as a reference point, and the pilot's measured baseline is what we use to estimate our own spend.